**When `autoFocus`, `rows`, or `isInteractive` has no effect**

Setting `autoFocus`, `rows`, or `isInteractive` in a Claude Code mod does nothing once the VS Code extension is the app drawing the result. A mod is a plugin whose `ui.render` hook builds a tree of elements, and the extension treats certain props in that tree as unwritten. It skips `autoFocus` on both the `Input` and `Select` elements. It skips `rows` on an `Input`, and on an `Svg` element the skipped prop is `isInteractive`.